A HIPAA agreement or a public-sector agreement rules an organization out of the improved way Claude remembers context from chats. A custom data retention period covering chats doesn't rule it out, but adds a condition: the new unified Claude experience must be on for that organization. Both limits concern what Claude calls the new memory experience, as opposed to legacy memory.